Among its notes for Claude, the audit-xls skill singles out sign convention errors and describes them as "extremely common" in financial spreadsheet models. The example it gives is positive versus negative signs for cash outflows. audit-xls audits spreadsheets for formula accuracy, errors and common mistakes, and sits in the earnings-reviewer agent plugin of Anthropic's GitHub repository anthropics/financial-services.